**Constructor args for the example S3 session store in the TypeScript Agent SDK?**

Three: `bucket`, `prefix` and `client`, where the client is an `S3Client` from `@aws-sdk/client-s3`. `S3SessionStore` is a reference adapter for the Claude Agent SDK for TypeScript that keeps session transcripts in S3. It isn't on npm or maintained as production code, so copy it into your project and import it locally:

```typescript
import { S3Client } from '@aws-sdk/client-s3'
import { query } from '@anthropic-ai/claude-agent-sdk'
import { S3SessionStore } from './S3SessionStore.js'

const store = new S3SessionStore({
  bucket: 'my-claude-sessions',
  prefix: 'transcripts',
  client: new S3Client({ region: 'us-east-1' }),
})

for await (const message of query({
  prompt: 'Hello!',
  options: { sessionStore: store },
})) {
  // ...
}
```

The IAM actions required on the bucket or prefix are `s3:PutObject`, `s3:GetObject`, `s3:ListBucket` and `s3:DeleteObject`.